**Decision guide: Claude enterprise search or a standard project?**

People on Claude for Work plans (Team and Enterprise) can work in two kinds of project. A standard project is a general-purpose workspace that a user creates. Enterprise search is the pre-configured "Ask Your Org" project in the sidebar, built for searching an organization's knowledge sources, such as Slack and Microsoft 365, in one place.

| | Standard project | Enterprise search |
|---|---|---|
| System prompt | Customizable by users | Managed by Anthropic and optimized for search |
| Purpose | General-purpose workspace | Organization knowledge search |
| Connector setup | Manual configuration each time | Guided onboarding with recommended connectors |
| Availability | User-created | Automatically provisioned for the organization |
| Updates | Static unless manually changed | Automatic improvements from Anthropic |

Pick enterprise search when the answer lives somewhere in the company's tools. It is particularly valuable for an executive briefing ("Summarize key updates across the business"), for project research ("What are the main reasons customers cite for why they pick our competitors?"), and for policy and process questions ("What is our vacation policy?"). It also suits onboarding, where a newcomer might ask who to talk to about a topic, and performance reviews, where a manager wants discussions and documents related to an employee's Q3 projects.

A standard project is the better fit when you want to write the system prompt yourself, when the work is general and not centered on finding company knowledge, or when you want a workspace that stays the same until you change it.